**Decision guide: which Claude Code release a scripted or managed setup needs**

Teams that run Claude Code, Anthropic's agentic coding tool, from scripts, the SDK or company machines can match a need to the version that first met it.

**Does your program read stream-json output and need to see what subagents say?** Subagents are agents to which a session delegates work. Version 2.1.211 introduced the `--forward-subagent-text` flag and the `CLAUDE_CODE_FORWARD_SUBAGENT_TEXT` environment variable, which add subagent text and thinking to that output.

**Do your configuration files spell numbers as `64_000` or `1e6`?** Digit separators and scientific notation became valid in 2.1.211 for integer environment variables such as timeouts, token budgets and retry counts.

**Must Claude Code start through a corporate launcher?** Look to 2.1.208, which added `CLAUDE_CODE_PROCESS_WRAPPER`. With it, agent view and the background service run every Claude Code self-spawn through a required wrapper executable.

**Do print or SDK sessions load many MCP (Model Context Protocol) tools?** The changelog reports that 2.1.208 reduced CPU overhead per tool call by caching tool-pool assembly, with tool rounds up to 7x faster at high tool counts. For memory and disk, it reports that the same version capped the file edit read cache at 16 MB in place of pinning up to 1,000 full files, cut transcript size by up to 79x in edit-heavy sessions, and bounded checkpoint disk usage by pruning superseded file-history backups.

**Do you rely on auto mode?** In 2.1.210, its permission classifier took Sonnet 5 as the default for external sessions. The session's first request validated that model, which then stayed pinned for the session.